**Q: I tested my command on a Mac and on Linux. That should cover the platform part of the plugin-dev pre-release checklist, shouldn't it?**

Not quite, because the checklist names a third platform. The pre-release checklist for marketplace slash commands, found in the marketplace-considerations reference of the plugin-dev plugin's command-development skill, has five categories: Functionality, User Experience, Distribution, Quality and Support. Platform testing belongs to Functionality, which asks that the Claude Code command works on macOS, on Linux and on Windows (WSL). The same category has three more items: all arguments tested, error cases handled and edge cases covered. You still have the Windows (WSL) check to do, along with any of those three you haven't completed.